Broken thinking in recent turns, right after a summary was put in place, can come from a single inserted message. Look at what sits directly behind the summary: the unsummarized turns should follow it, and a `role: "system"` message wedged in ahead of them is what breaks their thinking. A message that restates instructions belongs further down, after the new `user` turn that follows those turns. The summary in question is the `compaction` block of Claude API on-demand compaction (beta `compact-2026-09-04`).